An event from August 2026 falls after the cutoffs of Claude Fable 5.2 and Claude Haiku 5.5, which are June 2026, and before those of Claude Opus 5.6 and Claude Sonnet 5.6, which are October 2026. Each model has two such dates, matching in these four cases. The one covering the wider span of data used is the training data cutoff. The one up to which knowledge is most extensive and dependable is the reliable knowledge cutoff.